Learners on a language-exchange app keep writing to support with the same question: why did my message vanish? The app screens chats with the Claude API but discards everything except the verdict. For production moderation, the recommended practice is to give informative, constructive feedback whenever input is blocked or a response is flagged, so that people understand the reason and know how to rephrase appropriately.

The text can come from the moderation call itself. The prompt asks Claude for JSON with `violation`, `categories` and `explanation`, and the last field states why the message is unsafe. In Python, with `assessment` as the parsed JSON:

```python
if assessment["violation"]:
    explanation = assessment.get("explanation")
    print(f"Explanation: {explanation}")
```

The prompt requests `explanation` only when there is a violation. Removing the field reduces output tokens, but it also removes this supply of user feedback.